Which tools belong to the client process in a Claude Managed Agents session on a cloud environment? All of the custom tools that the client is responsible for answering, with none left out, and nothing from the built-in set. A shell command that the agent intends for its sandbox would otherwise execute a second time, on your hardware. This is the rule for what to give the session tool runner in the Python, TypeScript and Go SDKs: pass it your custom tools, and on cloud environments keep the agent toolset (`agent_toolset_20260401`) away from it.